Client SDKs are the client libraries that Anthropic provides for calling the Claude API from a developer's own code. Reference documentation exists for Python, TypeScript, C# and other languages. The Claude API quickstart also walks through SDK examples in Java, PHP, Ruby and Rust, each of which creates a client, sends one message to Claude and prints the text of the reply.